`SDK/x64/h/meeting_service_interface.h` is the header where all available controllers of the Zoom Windows Meeting SDK can be browsed, at lines 1103-1314, according to the Zoom plugin's guide in Anthropic's knowledge-work-plugins repository. That guide is based on SDK v6.7.2.26830. After choosing a feature to implement, a developer finds its own header file in the folder `SDK/x64/h/meeting_service_components/`.